**Q: My Claude Fable 5.1 agent says nothing between tool calls, and I see empty `thinking` blocks in the responses. Should I start rewriting my system prompt?**

Check your client first. Claude Fable 5.1 writes short notes between tool calls about what it just found and what it is doing next, and the Claude API returns them as progress-update `thinking` blocks. Under the default `thinking.display` value of `"omitted"`, those blocks are empty. The model may be producing updates that simply never reach your users because you aren't requesting them. Setting `display` to `"updates"` (beta, header `thinking-display-updates-2026-08-18`) or to `"summarized"` delivers the notes. Once you know they arrive, you can judge whether the prompt needs changes.